**Where a plain JSON schema goes in a Claude request**

You have a schema describing a city and want Claude to answer in that shape through structured outputs. Wrap it as `{"type": "json_schema", "schema": {...}}` and add the wrapper to the body you post to `https://api.anthropic.com/v1/messages`. The field that receives it is `format`, nested under `output_config`, usually written `output_config.format`.

```json
{
  "model": "claude-opus-5-6",
  "max_tokens": 1024,
  "messages": [{"role": "user", "content": "Which city is the capital of Portugal?"}],
  "output_config": {
    "format": {
      "type": "json_schema",
      "schema": {
        "type": "object",
        "properties": {"city": {"type": "string"}},
        "required": ["city"],
        "additionalProperties": false
      }
    }
  }
}
```